Running shell commands, operating a computer, keeping memory and editing text files are all things a Claude agent can be equipped for on Amazon Bedrock's `bedrock-runtime` endpoint, using the Bash, Computer use, Memory and Text editor tools. An agent that also expects Claude's built-in web search, web fetch, code execution or advisor tool will not find them there. Those four are server-side tools, a category that `bedrock-runtime` does not support.